Four kinds of shortcoming in existing treatment are recorded when Claude drafts a trial protocol: limited efficacy expressed as percentage of responders, safety and tolerability problems, practical barriers like cost and access, and unmet needs in patient subgroups. These come after an account of first-line treatments and pivotal-trial outcomes, identified by NCT registration number, with response, survival and symptom-improvement figures. The clinical-trial-protocol skill in the anthropics/healthcare repository calls this subsection Current Standard of Care.